A hook can spare a Claude Code user the interactive permission prompt for a tool call, within limits. It cannot override deny or ask rules, enterprise managed deny lists included. Four kinds of prompt also survive: network path reads, MCP tools flagged `requiresUserInteraction`, tools marked `always_ask` by an Agent SDK app (unless the permission mode approves the call), and connector tools set to `ask` by the organization where that setting reaches the session. The output below, from a `PreToolUse` hook exiting 0, uses the `"allow"` value:

```json
{
  "hookSpecificOutput": {
    "hookEventName": "PreToolUse",
    "permissionDecision": "allow"
  }
}
```